**Six ecosystems, each with its own version syntax**

An online bootcamp grades student projects written in several languages, and its grading agent needs the same tools on hand every time. The developer is unsure which installers are available and how to write a fixed version for each.

In Claude Managed Agents (beta, header `managed-agents-2026-04-01`), the `packages` field of a cloud environment preinstalls software in the agent's sandbox. It supports `apt` (system packages through apt-get), `cargo` (Rust), `gem` (Ruby), `go` (Go modules), `npm` (Node.js) and `pip` (Python). They run in that alphabetical order, and versions can be pinned. This Python SDK `config` shows each format:

```python
config={
    "type": "cloud",
    "packages": {
        "apt": ["graphviz"],
        "cargo": ["hyperfine@1.18.0"],
        "gem": ["rails:7.1.0"],
        "go": ["golang.org/x/tools/cmd/goimports@latest"],
        "npm": ["express@4.18.0"],
        "pip": ["sqlalchemy==2.0.30"],
    },
    "networking": {"type": "limited", "allow_package_managers": True},
}
```

With `limited` networking, omitting `allow_package_managers` here produces a 400 error.